`platforms` and `check-eligibility` are two docs pages for User Profiles, the Claude Platform feature that attributes requests to profiles. The `platforms` page gives the rules for each cloud platform. The `check-eligibility` page covers which customers are eligible for zero data retention. Both are linked from the User Profiles overview at `https://platform.claude.com/docs/en/manage-claude/user-profiles.md`.